**Email to a client: availability and price of server-side fallback**

Subject: Your questions on automatic retry after refusals

Hi Dana,

You asked whether Claude Platform can handle refusals without your app making a second call. Server-side fallback does that: the API retries the refused request on another model and returns one response. Here are the answers to your three questions.

*Where does it run?* It is available on the Claude API and on Claude Models on Google Cloud (Anthropic managed). It is a beta on both, and the beta header is `server-side-fallback-2026-07-01`.

*Is your model covered?* Your app uses `claude-sonnet-5-5`, which is supported. The full set is:

| Family | Supported models |
| --- | --- |
| Sonnet | `claude-sonnet-5-6`, `claude-sonnet-5-5` |
| Opus | `claude-opus-5-6`, `claude-opus-5-5`, `claude-opus-5` |
| Mythos | `claude-mythos-5-2`, `claude-mythos-5-1` |
| Fable | `claude-fable-5-2`, `claude-fable-5-1`, `claude-fable-5` |

*What will it cost?* There is no surcharge for the feature. You pay for attempts, each at the prices of the model that ran it. One request can therefore involve two price lists. If `claude-sonnet-5-5` declines partway through its output and a fallback model answers, the first attempt is charged at `claude-sonnet-5-5` rates and the second at the fallback model's rates.

Because you need a forecast, I suggest naming the models in the `fallbacks` field. A named list tells you in advance which prices can come into play. The trade-off is upkeep, since you would be the ones keeping that list current. Let me know who on your side should own it and I'll add it to the handover notes.

Best,
Marek